Students need to see that a drafted client update still requires review, while clients should never see that internal note. To serve both needs, the tag `[AI-ASSISTED DRAFT — requires review per plugin config supervision step]` sits above the brief status update template rather than inside the letter body, and it has to be removed before sending. This handling is set out in the client-letter skill of the legal-clinic plugin, which Anthropic publishes in its claude-for-legal repository.